"In minutes" is the time frame that one Claude plugin's listing gives for creating contracts, agreements, forms, and approval documents. That listing also says users need not start from scratch, and names contracts, onboarding paperwork, and consent forms among the signature-requiring documents that the plugin suits. The plugin described is Jotform Sign, and both statements are claims made by its listing.